**`tool_result` rules for the message after `tool_use`**

`tool_result` blocks carry tool output back to the Claude API in the user message that follows an assistant response containing `tool_use` blocks. Two rules govern that message. It needs one `tool_result` for every `tool_use` block, and the `tool_result` blocks go ahead of any text. A `tool_use` ID with no result, or a message whose first content block isn't a `tool_result`, fails at request time with an error containing this text:

```
tool_use ids were found without tool_result blocks immediately after
```